**Having the Ruby SDK run the tool loop**

Instead of executing each tool call and sending results back by hand, a Ruby program can let the Anthropic Ruby SDK do both the execution and the continuation of the conversation. That job belongs to the auto-looping tool runner. Because it is in beta, it is reached through the `beta` namespace as `client.beta.messages.tool_runner`. Below, `tool` is an instance of an `Anthropic::BaseTool` subclass, such as a calculator, and the block prints each message's content.

```ruby
runner = client.beta.messages.tool_runner(
  model: "claude-sonnet-5-6",
  max_tokens: 1024,
  messages: [{role: "user", content: "What's 15 * 7?"}],
  tools: [tool]
)

runner.each_message { puts _1.content }
```